A film festival's submissions team wants a clean sandbox for each session of its screening agent, built on self-hosted Claude Managed Agents (beta). The open question is which piece of software picks up new work and which one launches the sandbox. Three setups answer it differently.

With Anthropic's Helm chart, meant for Kubernetes clusters, a dispatcher claims the work and starts one pod per session. Those pods don't support custom tools, so check the agent's tool list before choosing it.

With a spawn script, the `ant` CLI does the claiming and then calls a script that the team writes. The script can launch a sandbox on any platform.

With the SDK poller, the team's own code handles both steps: it claims the work and launches the sandbox.

If the festival has no cluster, it picks between the last two.